The Message Batches API lets Claude Opus 4.7 produce up to 300K output tokens when the `output-300k-2026-03-24` beta header is sent. This capability is in beta and belongs to batches only; the synchronous Messages API limit for the model is 128K tokens. Eight other models support the same header: Claude Opus 5.5, Claude Opus 5, Claude Opus 4.8, Claude Opus 4.6, Claude Sonnet 5.5, Claude Sonnet 5, Claude Sonnet 4.6 and Claude Haiku 5.5.